Choosing the model that members start with and limiting the models that developers can pick are handled in separate places on Claude Enterprise. For chat and Cowork, an admin sets an organization default model in the admin console. For Claude Code, the admin narrows model selection in managed settings, using the `availableModels` key. Organizations that access Claude Code through Claude Console/API don't get a native interface for this kind of model governance.